Header values registered on an Anthropic telemetry destination can be written but never read back: they are write-only. What a Terraform configuration can see is which request headers are registered, by name only. That list of names is the `header_names` attribute, found on every item of the `anthropic_beta_telemetry_destinations` data source in the Anthropic Terraform provider.